**`error` and `api_error_status` for a full-disk login refresh**

`error` and `api_error_status` are the fields that describe the failure when a full disk keeps the login from being refreshed in the TypeScript Claude Agent SDK. Version 0.3.301 changed both values for that case. `error` became `invalid_request`, where it had been `authentication_failed`. `api_error_status` became `null`, where it had been 401. The change concerned refresh failures caused by a full disk.